**Q: Is there somewhere in Claude's own interface where I can see what an MCP prompt looks like in practice?**

Look below the chat input. The workflow buttons that appear there in Claude's interface are examples of prompts. In MCP (Model Context Protocol), a prompt is the user-controlled primitive: a predefined workflow that runs when a user triggers it. Each of those buttons stands for a predefined, optimized workflow, and a user can start it with a single click. The click is the user action that makes it user-controlled. A button is only one possible trigger for an MCP prompt, since menu selections and slash commands can also let users run one.